**Our product manager wants to look at a misbehaving Claude Managed Agents run without touching code. Is there a UI, and can anyone on the team open it?**

There is a UI, the Console session viewer, but only Developers and Admins can use it, so check the manager's role first. In the Console sidebar, go to **Managed Agents** -> **Sessions**. The viewer combines a session list, a timeline minimap, a transcript and an Inspector side panel, and it is the place to debug before parsing the event stream yourself. To point someone at one specific event, append `?event={event_id}` to the session URL. That deep link is handy in error reports alongside the Console link.